The MCP OAuth credential in a Claude Managed Agents (beta) vault has two top-level fields, `display_name` and `auth`. Inside `auth` go `type: "mcp_oauth"`, `mcp_server_url`, `access_token`, the `expires_at` timestamp and an optional `refresh` block, which enables auto-refresh. The example below leaves `refresh` out, so access would end when the token expires.

```json
{
  "display_name": "Notion (workspace-foo)",
  "auth": {
    "type": "mcp_oauth",
    "mcp_server_url": "https://mcp.notion.com/mcp",
    "access_token": "<current access token>",
    "expires_at": "2026-04-02T14:00:00Z"
  }
}
```